# Field Guide: Four Places Where Parsing and Types Shifted in August 2026

Integrations can break where they read data as well as where they send it. These Claude Platform changes affected values, formats, and types.

**New `product_surface` values.** The Compliance API local session endpoints return transcripts of sessions on users' machines. On August 26, 2026, they began including Claude Science sessions and Claude for Microsoft 365 sessions in Excel, PowerPoint, Word, and Outlook. This was a beta for Claude Enterprise organizations, using the existing Compliance Access Key and the `read:compliance_user_data` scope. The session endpoints left beta for Cowork and Claude Code sessions that day. The Microsoft 365 values share a prefix, so match on it, as in this Python helper:

```python
def is_new_surface(product_surface: str) -> bool:
    return (product_surface == "claude_science"
            or product_surface.startswith("office_agents"))
```

**Two Files API formats.** After the Files API left beta on the Claude API on August 19, 2026, a `/v1/files` request carrying `files-api-2025-04-14` kept working and got the previous format. Without the header, the current format applied: file objects reported `expires_at` (set by `expires_in_seconds` at upload), and listing used `page` and `next_page` with an `ids[]` filter. The parser must match the header choice.

**An awaitable parse.** In Python SDK v1.0 (August 20, 2026), `.with_raw_response` results on the async client required `await response.parse()`. The same version made `AnthropicBedrock` raise an error with no AWS region configured, where it had defaulted to `us-east-1`.

**Per-tool types.** For Claude Managed Agents, the typed SDKs turned `agent_toolset_20260401` `configs` entries into per-tool types on August 19, 2026. At the API level, `name` identified an entry and `type` was optional, so requests with only `name`, `enabled`, and `permission_policy` still worked.